**Q: Inside one of my desktop tools I want to reuse another one, so I called `this.toolResult(...)` with a made-up block. Now the call hangs. Why?**

It is waiting on itself. In the Anthropic TypeScript SDK's beta computer toolset, calling `run` or `toolResult` from inside a tool of your `BetaAbstractComputerToolset20260801` subclass makes the call wait on itself, so neither is the way to chain tools. The tools are ordinary methods on your class, and you should call the other tool's method directly. A tool that needs a capture of the screen, for example, can call `this.screenshot()` if your subclass overrides `screenshot`. Keep `toolResult()` for code outside the tools, such as a manual loop that answers the model's `tool_use` blocks.